**Has the "working directory no longer exists" error for Claude Code background sessions changed across versions? My team sees it behave differently on different machines.**

It has changed twice. Before v2.1.257, a background session whose directory was removed during startup looked as if it had started, then turned up in agent view as a failed row giving the same reason. From that version on, Claude Code doesn't start the session and reports `working directory no longer exists or is not accessible`.

The second change concerns a directory that was already missing before you started the session. Versions before v2.1.281 used the same "no longer exists" message for that case too, whereas v2.1.281 and later report `could not be resolved on disk`.